An agent that refactors large codebases continues Claude's long responses across several requests, and its author marks every job as finished as soon as the loop exits. Some jobs ended for other reasons. With Resumable Messages, the Claude API beta that lets one assistant turn span several requests, leaving the loop only means that no `available` resumption token came back. The next step is to read `stop_reason` on that last response.

Six values have their own handling in the stop-reason rules for Resumable Messages: `tool_use`, `refusal`, `model_context_window_exceeded`, `max_tokens`, `server_timeout` and `pause_turn`. The agent should branch on them and follow those rules. One rule matters directly to an agent that edits files: when `stop_reason` is `refusal`, it must not run the tool calls in that response.